Six months after engineers at a retailer picked up Claude Code on their own, staff engineer Marcus noticed that every squad had a different setup. One squad's useful instructions never reached the others, and usage had stopped growing.

Anthropic describes this pattern in its May 14, 2026 article on Claude Code in large codebases. In its view, bottoms-up adoption generates enthusiasm but can fragment without someone to centralize what works. Anthropic warns that without that centralizing work, knowledge will stay tribal and adoption will plateau.

The remedy is an individual or a team that assembles the right Claude Code conventions and evangelizes them. Anthropic offers two examples. One is a standardized hierarchy of CLAUDE.md files, the context files Claude reads automatically. The other is a curated set of skills, which are packaged instructions for specific task types, and plugins, which bundle skills, hooks and MCP configurations for distribution.